Marcus supports two internal apps and often switches from one project folder to the other in the middle of a Claude Code session. He wants to know whose settings are in effect after the switch.

Moving the session with `/cd` changes which project settings are read. From Claude Code v2.1.246 on, after `/cd` both project files come from the new directory: the shared `.claude/settings.json` and the personal `.claude/settings.local.json`. Earlier versions don't meet the requirement for this.

The local file is placed by its usual rules. In a git repository it sits at the repository root, or the main checkout's root in a worktree. It stays with `.claude/settings.json` outside a git repository, on Windows, when the root is his home directory, or when his user doesn't own the root or its `.git` or `.claude` entry.